Two engineers at a tutoring startup compute the cost of the same Claude eval run and get figures several times apart. One charged every input token at the fresh-input price. The other accounted for tokens read from the prompt cache.

Their disagreement is about the pricing basis, the set of assumptions that turns token counts into money. A Claude cost-reduction search locks and states that basis up front, covering three choices:

- which price sheet applies
- whether costs are cache-adjusted
- whether promo or standard prices are used

A single run's reported cost can diverge severalfold across bases. Cached input bills below the fresh-input price, at a rate that depends on the model, so cache-adjusted and flat accountings separate fast when cache rates are high. The tutoring team agrees on one basis, writes it down before round 1, and measures every candidate against it.